Halfway through drafting a large grant proposal, Lucía, a program officer at a university foundation, starts wondering how close she is to running out of room to keep working with Claude. She is an ordinary user on her employer's Claude Enterprise account, not an admin, and the proposal is due Friday.

Claude Enterprise spend alerts reach users as well as admins. Lucía is notified in the app at 75% and again at 95%, so she gets an early notice and a late one. If she expects the proposal to need more, she can request an increase without leaving Claude, which keeps her in the same place where she is writing. Her thresholds differ from those of admins, who are notified at 75% and 90% of an organization spend limit.